**Q: I'm new to this and not in a specialized team. Is one of Anthropic's finance plugins for Cowork meant for general analyst work?**

That would be the financial analysis plugin. Anthropic describes it, in its "Cowork and plugins for finance" announcement, as supporting the baseline workflows that all finance analysts need. Those workflows are market and competitive research, financial modeling, and PowerPoint template creation and quality checking. The other four plugins that Anthropic built are narrower: investment banking, equity research, private equity and wealth management each support workflows specific to one key finance function. All five are in Anthropic's public finance plugin repository.